Channel memory in Claude Tag is the set of notes that people in a Slack channel create by telling Claude to remember something. Through it, channel members can shape how Claude responds in their channel. Memory has no effect on access: members can't use it to change which credentials or repositories Claude has. Those are bundle configuration, set through the bundles that apply to the channel, its workspace or all of Slack.